A podcast producer records interviews over Zoom and wants a button in the studio's Windows app that ends the automatic text once the interview is finished. In the Zoom Meeting SDK for Windows, live transcription (automatic speech-to-text) is stopped with `IClosedCaptionController::StopLiveTranscription()`. The method takes no arguments and returns an `SDKError`, which is `SDKERR_SUCCESS` when the call succeeds. The Zoom plugin's example wraps it in a small function that the button could call. That function returns early if the caption controller pointer, `g_captionController`, is null, and it prints a confirmation only on success.

```cpp
void stopLiveTranscription() {
    if (!g_captionController) return;

    SDKError err = g_captionController->StopLiveTranscription();
    if (err == SDKERR_SUCCESS) {
        std::cout << "Live transcription stopped" << std::endl;
    }
}
```